**My understanding is that the brief-section-drafter skill labels each citation by where it came from. Is that so, and what are the labels?**

That's correct. The skill, found in the litigation-legal plugin of Anthropic's claude-for-legal repository, tells Claude to tag every citation in the draft with its origin. Citations retrieved through a legal research connector get `[Westlaw]`, `[CourtListener]`, `[Trellis]`, `[Descrybe]`, or the name of the MCP tool. Those found through web search get `[web search — verify]`. Anything recalled from training data is tagged `[model knowledge — verify]`. A citation that the partner or senior associate supplied is tagged `[user provided]`.